`batch_delete_emails` and `batch_modify_emails` are the two batch message operations of the Zoom Mail API, as listed in the Mail reference of the Zoom plugin for Claude. The first deletes the specified emails as a batch, and the second modifies the specified emails as a batch. Both use POST and belong to the Messages tag.

```
POST /emails/mailboxes/{email}/messages/batchDelete   batch_delete_emails
POST /emails/mailboxes/{email}/messages/batchModify   batch_modify_emails
```